**Where do I find the ID for my Compliance Settings?**

*I assumed I'd have to list our compliance settings first, pick out an ID, and then fetch that record from the Claude API. I can't find the ID anywhere. What am I missing?*

There is no ID to find. Compliance Settings is a singleton resource in the Claude API, meaning every organization has exactly one. Since there is nothing to choose between, the resource is addressed without an identifier, and the path ends at the resource name: `GET /v1/organizations/compliance_settings`. Call that path as written, with nothing appended, and you get your organization's Compliance Settings. The endpoint, Get Compliance Settings, belongs to the beta organization part of the Claude API reference.